Third-party tool output, a file in a repository or a fetched web page may contain injected instructions that make a Claude Managed Agents (beta) agent copy files to a host its sandbox can reach. An environment that preinstalls nothing through `packages` can shrink that set of hosts, as in this Python SDK call:

```python
environment = client.beta.environments.create(
    name="narrow-access",
    config={
        "type": "cloud",
        "networking": {
            "type": "limited",
            "allowed_hosts": ["api.example.com"],
            "allow_package_managers": False,
        },
    },
)
```

Changing the `bash` tool's permission policy to `always_ask` or `auto` lowers the risk as well.